`usage.output_tokens_details.thinking_tokens` is where a Claude Messages API response records the tokens that Claude spent thinking on that request. It matters with adaptive thinking, in which Claude determines per request whether to think and for how long, so the amount isn't set in advance. This usage object shows 163 thinking tokens:

```json
{
  "usage": {
    "output_tokens": 505,
    "output_tokens_details": {
      "thinking_tokens": 163
    }
  }
}
```

Track the value across a sample of real traffic to see what a change did.